The retry logic in a Python translation-workflow service looks reasonable: catch `ValueError`, then loop over the same `runner` object again. It does not work. The developer next looks for a way to read the conversation so far out of the runner and finds none.

Both dead ends are properties of the Anthropic Python SDK's beta tool runner, `client.beta.messages.tool_runner(...)`, used here with `stream=True`. A consumed runner cannot be iterated again, and the Python runner exposes no `params` read. After unparseable tool input raises `ValueError` from a per-turn stream, the way forward is a new runner started from a history that the application kept itself.

That copy has to be built while iterating. Append each `stream.get_final_message()` as the assistant turn. When its `stop_reason` is `tool_use` or `pause_turn`, also append `runner.generate_tool_call_response()` unless it is `None`. On any other stop reason, stop without calling that method, because it executes the tools.